**Continuing a Managed Agents session that its budget stopped**

A session budget in the Claude API's Managed Agents beta is measured against tracked list cost. The agent stops when that cost reaches the budget, and it also stops when the session has used a model that has no list price, because the budget has no way to measure that usage. The usual way forward is a higher budget. When the increase is rejected because of an unpriced model, removing the budget is the fix. Either case appears on `session.status_idle` as the stop reason `budget_reached`.